**Discarding a bucket registration no workspace has used**

A bucket registered for customer-owned storage (Enterprise Frontier Safeguards, beta) that has never served any workspace can have its record removed immediately through the Claude Admin API. Such a record, called an External Storage, has status `available` or `pending_configuration`; once a workspace has used it, removal this way is no longer possible. The bucket and the grants to Anthropic survive in your Google Cloud project. The Python SDK method is `client.beta.organization.external_storage.delete`:

```python
client = anthropic.Anthropic()

deleted = client.beta.organization.external_storage.delete(
    "estrg_01SDCCSbTxrXDpWc1phhtcfK"
)

print(f"id: {deleted.id}")
```